**Q: Excel generation with Claude Skills works in my Python code. What changes for PowerPoint?**

Apart from the prompt, only the `skill_id` changes: `xlsx` becomes `pptx`, the Anthropic-managed PowerPoint skill. In the Claude Cookbook tutorial "Introduction to Claude Skills" (October 14, 2025), the call still goes through the beta Messages API, the required code execution tool is still `code_execution_20250825`, and the three betas are identical to those in the Excel request. With `client` as an `Anthropic` client from the Python SDK:

```python
pptx_response = client.beta.messages.create(
    model="claude-sonnet-4-6",
    max_tokens=4096,
    container={"skills": [{"type": "anthropic", "skill_id": "pptx", "version": "latest"}]},
    tools=[{"type": "code_execution_20250825", "name": "code_execution"}],
    messages=[{
        "role": "user",
        "content": "Create an executive summary presentation with 3 slides about Q3 results",
    }],
    betas=["code-execution-2025-08-25", "files-api-2025-04-14", "skills-2025-10-02"],
)
```